Listing message batches on Claude Models on Google Cloud (Anthropic managed) is open to all three predefined IAM roles, including `roles/claude.viewer`: `GET /v1/messages/batches` needs `messageBatches.list`. Starting, stopping or removing a batch takes `roles/claude.user` or `roles/claude.admin`. To submit one with `POST /v1/messages/batches`, a caller needs `messageBatches.create`. Canceling through `POST /v1/messages/batches/{message_batch_id}/cancel` calls for `messageBatches.cancel`. Removal with `DELETE /v1/messages/batches/{message_batch_id}` depends on `messageBatches.delete`.